**Regulatory and clinical work in Anthropic's life sciences vision**

The Enterprise AI Transformation Guide for Life Sciences, published by Anthropic, envisions changes for two functions beyond research. Regulatory teams would prepare submissions in weeks instead of quarters, supported by AI assistants that understand CFR, ICH guidelines and global requirements. Clinical operations would resolve protocol questions and safety signals in near real time. Both outcomes belong to the guide's picture of how an organization could look six months ahead.